When requests through a Claude Enterprise MCP tunnel fail, the fault can lie with the connection, with the certificate, or with your own MCP server. Telling these three apart takes only a handful of commands, and the procedure that collects them is the tunnel check. Repeat it on every install of the tunnel stack.